**Principal Access Boundary policy for Claude Tag**

A Principal Access Boundary policy is an optional Google Cloud policy that limits where Claude Tag's Google Cloud identity can reach. It lists your organization, folders, or projects. Without it, Claude can reach a resource in any project that grants the identity access, even a project outside your Google Cloud organization. Once the policy is bound, Google Cloud blocks covered permissions on resources that none of the identity's policies include, whatever roles those resources grant. Skip the policy if Claude should reach other organizations.